The design-space-explore skill in Anthropic's Claude for Manufacturing plugin tells Claude always to compute and show the actual number of CAD variants a plan would generate. A plan can sound reasonable when described in words and still turn into an unreasonable number of variants once multiplied out. The skill gives the case of five parameters at five values each, which comes to 3,125 combinations. The engineer needs the number, not the description, to decide whether the run should go ahead.